Custom reports, Explorations, dashboards and ecommerce funnels are four things a user can build with help from one plugin in the Claude plugin marketplace, according to its listing. The plugin is designed for Google Analytics 4 (GA4) and Google Search Console and contains 20 practical skills. Automations.app offers it under the name Analytics & Search Console Skills.